**I maintain a Java integration that makes Claude call my lookup tool on every request through `toolChoice`. Will that survive the move to Claude Opus 5.6?**

It won't. Claude Opus 5.6 accepts two tool choice types in the Messages API: `auto`, which is the default, and `none`. Any other type can return a 400 error, and forcing a tool call is no longer possible. Switch the type to `auto`, then ask for the call in the prompt, for example by telling the model to use your lookup tool before it answers. The field's name depends on the SDK: `toolChoice` in Java and PHP, `ToolChoice` in C# and Go, and `tool_choice` elsewhere.